**How to check and share a mod with Claude Code 2.1.290**

A mod extends Claude Code, Anthropic's agentic coding tool, by registering hooks on named events. These steps use features that arrived in version 2.1.290.

1. **Pick colors from the typings.** The plugin hooks typings include `ThemeKey` and `Color` types as of this release. If your mod draws anything, your editor can list the theme colors that the drawing is able to name.

2. **Read server-side tool calls from `turn.step`.** If the mod needs to know about tool calls that the API ran itself (the advisor), look at `serverToolUses` in the result of the `turn.step` hook. Each call is given with its id, name, input, start and end.

3. **Inspect any `!` shell commands.** Skills and custom commands refuse a `!` shell command that holds raw control characters, with tab and newline as the only exceptions. The refusal message shows where the characters are, so you can find and remove them.

4. **Validate the hooks.** Run the validator:

   ```bash
   claude plugin validate
   ```

   For each hook that the mod registers at a gating site, the output says whether the hook has a `.catch`. With `--json`, the same information is reported as `gatingHooks`.

5. **Hand over the install command.** The built-in `plugin-authoring` skill was improved in this release so that Claude gives you the one command another person runs to install the mod you made. It also writes that command in a README's install section.